**OAuth tokens of an unlinked connection**

The OAuth tokens issued for a Linked billing connection stop working when that connection is unlinked, so you can remove them from your secret store. Later requests that try to bill the customer fail with `403 user_profile_billing_not_authorized`. A request sent with the customer's access token is the exception, since it can return `401 authentication_error` instead. Error handling for such requests should expect either code. All of this describes Claude Platform OAuth, a beta service, where a connection ties the customer's Claude organization to a user profile in yours.